**Does `~/keys/*.pem` in Claude Code's sandbox `denyRead` list work on WSL2?**

It does. On Linux and WSL2, the read lists under `sandbox.filesystem` (`denyRead`, `allowRead`, and `ask` entries for reads) treat wildcards in two ways. A trailing `/**` works, so `~/build/**` and `~/build` cover the same directory. Every other wildcard takes effect only when it sits after the first directory name of the entry's full path.

Expand your entry to check it. With a home directory of `/home/alice`:

```text
~/keys/*.pem              the entry
/home/alice/keys/*.pem    its full path
```

The first directory name is `home`, and the `*` appears later in the path, so the pattern is valid.